A user who has linked Claude to a company's service tickets, equipment records and manuals can end that link whenever they choose. The place to do it is Settings > Connected agents, a menu path found in Motherboard. From there the user disconnects the Motherboard connector, the read-only connection between Claude and the company's Motherboard workspace.